# Who decides whether a tool runs? A short lesson on `tool_choice`

Suppose a Messages API request offers three tools: `get_order_info`, `send_email` and `create_invoice`. The `tool_choice` parameter divides two decisions, whether to call and what to call, between you and Claude.

If the parameter is omitted, a request with tools gets `auto`. Both decisions belong to Claude, giving four possible outcomes: any of the three tools, or a plain response. Every Claude model supports `auto`, and it leaves room for thinking or an explanation ahead of the call. Asked about the weather with a `get_weather` tool available, Claude Opus 5 under `auto` often writes a `text` block first, for instance "I'll help you check the current weather and time in San Francisco.", and then the `tool_use` block with the call's `id`, `name` and `input`. Users can follow what is happening from that sentence, though its wording varies.

Under `any`, you have decided that a call happens, and Claude selects among the three tools. Under `tool`, you make both decisions by supplying a `name`. On a model that accepts forcing, such as Claude Opus 5, the forced response opens with the `tool_use` block and contains no preceding explanation or `thinking` block. Forcing returns an error with manual extended thinking (`thinking: {type: "enabled"}`). Claude Opus 5.6 and 5.5, Claude Sonnet 5.6 and 5.5, Claude Fable 5.2 and 5.1, and Claude Mythos 5.2 and 5.1 reject both forcing types with a 400 error.

The fourth type, `none`, means Claude can't call tools. It is also what applies by default when a request provides no tools.